A developer who looks for a Plugins API endpoint that creates a new marketplace, links one to a repository, or deletes one will not find it. For Claude Enterprise organizations, those three steps fall outside the API. The place to create, connect and delete plugin marketplaces is claude.ai, although the API can validate marketplace content beforehand.